# Timeline: policy-diff before and after a rule imposes requirements

The `policy-diff` skill of the regulatory-legal plugin, in Anthropic's claude-for-legal repository, compares regulatory changes with a company's policy library. Its instructions to Claude change with the stage that a rulemaking has reached.

**Pre-rule stage: ANPR or RFI.** An advance notice of proposed rulemaking (ANPR) or a request for information (RFI) imposes no requirements. A full gap-closure diff is therefore ruled out, and so are per-requirement "no gap" rows, because no requirements exist for comparison. Claude writes a pre-positioning analysis instead, a single paragraph that names the future exposure and the policies it would touch.

**The comment decision.** The pre-positioning analysis flags whether any of the notice's issue areas intersect with the company's practice in a way that warrants a comment letter. It also notes the comment deadline and the team's comment-decision owner, who is recorded in the plugin's CLAUDE.md config. The policies it names are those likely to need change once a final rule issues, and they are not presented as needing change today.

**NPRM or final rule.** With a notice of proposed rulemaking (NPRM) or a final rule, requirements are extracted and diffed against policy.

**Before acting on a diff.** The output template closes with "Verify citations before relying on them." Its regulatory citations and policy references are AI-generated and unchecked against any primary source, and such citations are sometimes fabricated, misquoted or stale. Accuracy, effective date and current status should be confirmed on the issuing authority's website, Westlaw or the firm's research platform. Source tags such as `[Federal Register]` and `[web search — verify]` show each citation's origin, and those marked `verify` are checked first.